**The Reviewer in Claude Science**

The Reviewer is a feature of Claude Science, the scientific research tools that a user turns on in Claude. Running it has Claude check its own work. It is meant for a specific point in an analysis: after Claude has run code with Claude Science. In a chat, the user starts the Reviewer from the activity panel. Claude can make mistakes, so results should be checked before anyone relies on them in research, publication, or decisions.